# Worked example: moving a `PreToolUse` guard to PowerShell

An administrator runs Claude Desktop on 3P on Windows devices that have no Git for Windows. A `PreToolUse` hook, which checks tool calls before they run, was written for Bash. It now blocks every call it matches with `blocking because Git Bash wasn't found`. A `PermissionRequest` hook written for Bash can fail the same way.

**First idea, rejected.** Adding just `"shell": "powershell"` or just `"onFailure": "continue"` doesn't fix the hook. Calls can stay blocked, or they go ahead unchecked.

**Second idea, rejected.** The check is available as `guard.exe`, and the administrator considers a wrapper script whose last line runs it. Such a script ends with 0 even when `guard.exe` exits with 2, so the program has to be started from the hook's command.

**Third idea, rejected.** This command has a flaw at its end:

```json
{ "command": "& \"C:\\path\\guard.exe\"; exit $LASTEXITCODE" }
```

If the program can't start, `exit $LASTEXITCODE` exits with 0. The tool call then goes ahead, and `"onFailure": "block"` doesn't prevent it.

**Final version.** The hook's relevant fields become:

```json
{
  "shell": "powershell",
  "onFailure": "block",
  "command": "& \"C:\\path\\guard.exe\""
}
```

PowerShell's call operator, `&`, starts the program. The program is the last thing that the command runs, and the command leaves its stderr unredirected. `guard.exe` exits with 0 to let a tool call go on and with 2 to block it. Had the check itself been written as a `.ps1` script, the script would give the same answers through its own `exit 0` or `exit 2`.